Santiago's mobile team has a guide meant only for screens that load remote images. That condition sits in the guide's header metadata, and the detailed rules live in a linked companion file. Automated reviews seem unaware of both.

The guide is a skill that Claude Code's Code Review includes through the root `REVIEW.md` on a protected branch. A review gets only the body of `SKILL.md`. The frontmatter, including the usage conditions in `description`, doesn't reach it, so Santiago repeats them in the body:

```markdown
Apply these rules only to screens that load remote images.
```

He also copies what the review needs from scripts, linked files, and `@file` references into `SKILL.md`. The review sees a link or `@file` reference to a repository file as plain text or a placeholder, so he states in words what each points to. Editing links also changes how the skill works in Claude Code.